Priya looks after repository settings for a small logistics startup. One teammate wants Claude to answer requests in issue comments, another wants automatic reviews on pull requests, and a third uses cloud sessions that fix pull requests. She expects three separate installs and wonders why the one install screen asks for more than the comment bot seems to need.

A single app serves all three. The Claude GitHub App, at github.com/apps/claude, is shared by every Claude feature that integrates with GitHub, including the Claude Code GitHub Action (which runs Claude Code inside repository workflows), Code Review, and auto-fix for pull requests in cloud sessions. A GitHub App has one permission set covering all of its features, so the list Priya sees includes some permissions that the Claude Code GitHub Action never uses. The Action itself relies on Contents, Issues, and Pull requests.